`POST /v1/organizations/users/{user_id}` changes a member's organization role in a Claude Enterprise organization. This Admin API endpoint accepts two values: `user`, a standard member, and `managed`, a member whose permissions come from the custom roles attached to their groups. The key needs the `write:members` scope, and a change to `managed` additionally needs `write:rbac_groups`. The Python SDK method is `update`:

```python
client = anthropic.Anthropic()

user = client.organization.users.update("user_01AbCdEfGhIjKlMnOpQrSt", role="managed")

print(f"id: {user.id}")
print(f"role: {user.role}")
```